Recurring repository review can become an unattended job: do one complete baseline review, then keep later runs short by resuming the same session. A Claude Agent SDK example builds a read-only agent that works this way. Its notebook walks through two cycles manually, after which the companion script `scheduled_review.py` puts the agent on a schedule. In the Claude Cookbooks this is the standalone recipe titled "Build a Scheduled Repository Reviewer."